Four broken settings stacked on top of one another were the plan for testing a garden center's stock-lookup agents: change everything, run one call, restore it all at the end. The agents belong to a self-hosted Claude Managed Agents deployment whose signed workload authorization grants go to a Keycloak realm, and the realm tests follow a tighter cycle.

For each test change, such as removing one role or altering the **Custom audience mapping** value:

1. Make the change in Keycloak.
2. Have the test agent call a tool, and check the session's deployment log.
3. Undo the change.
4. Make the same call again. It must work.

Step 4 applies after every undo. Each call needs a new session and a vault credential with every scope. If a test fails, the administrator fixes that check and repeats every test.